The PandaDoc connector for Claude depends on a PandaDoc account. According to its Claude Marketplace listing, the user connects that account, and from then on can manage their entire document workflow without leaving the conversation with Claude. PandaDoc itself is presented there as a way to create, send, sign and track documents.